**Q: Ran `/clear` in Claude Code by mistake. Any way to get the old conversation back?**

Yes, provided you are still in the same Claude Code process. Open the rewind menu with `/rewind`. At the top of the list is an additional entry that reads:

```
/resume <session-id> (previous session)
```

Selecting it resumes the conversation that was active before `/clear` ran. The entry doesn't stay indefinitely: it is offered until you exit Claude Code or resume a different session, so use it before doing either.